Running tools inside the polling process is optional in self-hosted Claude Managed Agents (beta). The `ant` CLI poller can call a script once per claimed work item, such as this one, which reads what the poller supplies:

```bash
#!/bin/bash
work_item="$(cat)"   # the work item, as JSON on standard input
echo "session: $ANTHROPIC_SESSION_ID"   # session the item represents
echo "work item: $ANTHROPIC_WORK_ID"    # the claimed item
```

`ANTHROPIC_ENVIRONMENT_ID` and `ANTHROPIC_ENVIRONMENT_KEY` are passed through to the script as well. You name the script with the `--on-work` flag of `ant beta:worker poll`.